`server.resources.limits.memory` sets the server's memory limit in a Kubernetes deployment of self-hosted Claude Managed Agents. Before redeploying an old release, set it in the old server values file to the limit that you run now, which is `6Gi` unless you changed it. If the old chart's 4 GiB limit applies instead, a session that has a thread larger than 512 MiB ends permanently.